A marketing intern shows her manager a draft page for a bicycle repair service. He says it looks machine-made but can't say why. The headline has one word in orange italics, the labels are in capitals, and a small tag sits above each block of text.

All three features appear in the frontend-design skill from Anthropic's claude-plugins-official repository, which tells Claude to avoid them as "the commonest tells of a generated page":

- accenting just a single word or phrase in a headline, such as setting one word in italic, bold or a different color;
- using all caps for labels;
- adding unnecessary typographic labels above content.

The skill classes these as default typographic treatments. Applied to the intern's draft, its guidance means dropping the accent on the single headline word, taking the labels out of all caps, and removing the tags that aren't needed.